Dotted keys such as `risk_detection.serve` describe nesting in the settings file of a self-hosted Claude Managed Agents server, with each dot marking one level. If a section with that name already exists in the file, add the key to it. These keys configure risk detection, which flags risky agent sessions. On Docker Compose and Kubernetes, set them in the file, not as environment variables, and apply the change afterward. Kubernetes expects them under `config` in your existing `server` block:

```yaml
server:
  config:
    risk_detection:
      serve: false
```